The `bash_code_execution` capability runs shell commands inside the container of the Claude API's code execution tool, an isolated sandbox on Anthropic's infrastructure. A developer does not define it separately. Claude gains access to it automatically when the request's `tools` array includes this entry:

```json
{
  "type": "code_execution_20260120",
  "name": "code_execution"
}
```

Because code execution is a server-side tool, the shell commands run in the container, not in the client application.